**Worked Example: A Mixed TypeScript and JavaScript Project That Uses yarn**

Suppose a developer works in Claude Code on a project containing `.tsx`, `.ts`, `.mjs`, and `.cjs` files, and prefers yarn as a package manager. The developer wants to know whether the typescript-lsp plugin fits and what to install.

*What is the plugin, and where does it live?* It sits in the `plugins` folder of `claude-plugins-official`, a GitHub repository belonging to Anthropic. The plugin is a language server for TypeScript and JavaScript in Claude Code, meaning that it provides code intelligence features. Go-to-definition, find references, and error checking are the ones its README names as examples.

*Are the project's files covered?* All four extensions appear on the plugin's supported list. The list has four more entries, `.js`, `.jsx`, `.mts`, and `.cts`, so files of those types would also be supported if the developer added them later.

*What does the developer run?* The plugin's README gives an npm command for installing the TypeScript language server globally and then a yarn command as an alternative. This developer takes the yarn route:

```bash
yarn global add typescript-language-server typescript
```

The command performs a global installation and lists two packages, `typescript-language-server` and `typescript`, which are the same two that the npm command in the typescript-lsp README names.